A yoga studio runs a repeating online class on Zoom, and the teacher is away for one date. The owner wants to call off that one session, keep the rest of the series, and have a cancellation email go out.

The `deleteMeeting` example in the partner-built Zoom plugin (anthropics/knowledge-work-plugins) supports two optional query parameters on Zoom's DELETE meeting request. The parameter `occurrence_id` cancels a single occurrence of a recurring meeting, and `schedule_for_reminder` sends a cancellation email. The function `deleteMeeting(accessToken, meetingId, options = {})` adds them from its options:

```javascript
if (options.occurrenceId) {
  params.append('occurrence_id', options.occurrenceId);
}

if (options.scheduleForReminder !== undefined) {
  params.append('schedule_for_reminder', options.scheduleForReminder);
}
```

The option names are camelCase, while the query parameters use underscores. When neither option is given, the URL `https://api.zoom.us/v2/meetings/${meetingId}` is sent without a query string.